**Specification: a read-only Monday report for Claude Enterprise administrators**

*Purpose.* The report lists invitations that nobody has answered and the groups of the enterprise with their roles. It calls only `GET` endpoints of the Admin API.

*Key.* Claude Enterprise has four invite endpoints. Listing (`GET /v1/organizations/invites`) and fetching one (`GET /v1/organizations/invites/{invite_id}`) need the `read:members` scope. Creating (`POST /v1/organizations/invites`) and withdrawing (`DELETE /v1/organizations/invites/{invite_id}`) need `write:members`, which the report's Enterprise Admin API key does not get. The group part needs `read:rbac_groups`.

*Part 1, open invitations.* The request is:

```
GET /v1/organizations/invites?statuses[]=pending
```

Leaving the filter out would mix `pending`, `accepted` and `expired` invites in one list, newest first. If readers later ask for lapsed invitations as well, the request adds a second parameter, `statuses[]=expired`, since each state is passed separately.

An invite object has `type: "invite"`, an `id` starting with `invite_`, and the fields `email`, `role`, `invited_at`, `expires_at`, `accepted_at`, `status` and `rbac_group_ids`. The report prints `email`, `invited_at` and `expires_at`, a deadline that the server chose when the invite was created. A fresh invite starts as `"pending"` with `accepted_at` equal to `null`.

*Part 2, groups.* `GET /v1/organizations/rbac_groups` returns `rbac_group` objects in a `data` array. Each carries `id`, `name`, `source_type`, `role_ids`, `created_at` and `updated_at`. The report prints `name` beside `role_ids`, the roles attached to the group, whose IDs start with `rbac_role_`. The response also holds the paging fields `has_more` and `next_page`, which the report checks before it treats the list as complete.